**The `limit` parameter of Claude Tag List Bundles**

`limit` is an optional query parameter of List Bundles, the beta Claude API method that lists an organization's Claude Tag Bundles at `GET /v1/organizations/claude_tag/bundles`. It sets how many items come back on each page. The value is an integer (format int32) between 1 and 100, and it defaults to 20 when the request omits it. This request asks for 50 Bundles per page:

```
GET /v1/organizations/claude_tag/bundles?limit=50
```